Removing the "choose an account" step

A university department has already federated Google sign-in to its in-house SAML identity provider through Cloud Identity. Lecturers using Claude Desktop on 3P with Google Cloud's Agent Platform (formerly Vertex AI) still see Google's list of accounts first, and several have picked a personal account by mistake. Wen, the support technician, has been emailing screenshots showing which entry to click.

One optional setting for in-app Google sign-in replaces those emails:

```
inferenceVertexOAuthLoginHint
```

When Wen sets this key, Google skips its own account chooser and routes straight to the department's identity provider with the user's identity pre-filled. The app still opens Google's authorization endpoint, because the Agent Platform accepts only Google-issued access tokens. The key is the optional last step of federation, after the SSO profile is assigned and users are provisioned into Cloud Identity.